Two chats, deleted in the same batch, behaved differently. A furniture manufacturer's developer clears old product-naming chats from the company's Claude Enterprise organization, and the price list that Claude produced in one chat is gone while a catalog draft from the other still exists.

Both outcomes match how the Compliance API's Delete chat endpoint works in the unified Claude experience. Almost all files that Claude gave the user are deleted along with the chat, with two exceptions. A file stays when another chat or project in the organization uses it. A file that Claude gave before October 8, 2026, can also remain, whichever way the chat is deleted.

The developer should check the catalog draft against both exceptions. To remove it regardless, pass its `claude_file_` ID, collected from Get chat messages before the chat was deleted, to Delete file. That call is permanent and needs the `delete:compliance_user_data` scope.